**A refusal stop with open scripts (Managed Agents, async tools)**

A refusal stops the turn on the primary thread and makes new calls from the agent's scripts fail. In a Claude Managed Agents session (beta) with async tools, those failed calls have no event, and they keep failing until the agent gives a response that isn't a refusal. Your next message leaves the scripts open, and the agent can read that message before the scripts end.